Whether a client ever sees a meeting prep document is the advisor's decision, carried out through their usual workflow and not by Claude. Trades are excluded as well, at every stage from placing to staging to confirming, and made-up performance numbers or plan probabilities have no place in the document. These three exclusions are part of the out-of-scope list for the `/pre-meeting` skill in Claude for Financial Advisors, a plugin from Anthropic.